**Lowering effort on the second attempt**

A code-review service runs claude-opus-5-6 with an effort level set in `output_config.effort`. When a review is refused, the team wants the second model to use a different level, but they know `output_config` must match for the refusal's credit token to redeem.

Fallback credit (beta `fallback-credit-2026-07-01`) has an exception for effort. On the Claude API, Claude Platform on AWS and Microsoft Foundry, the retry can change, add or remove the top-level `output_config.effort`. The rest of `output_config` still has to match.

The exception doesn't hold in two cases: when the token came from a message thread, and when the retry also has to leave out `thinking` or `output_config.task_budget`. If the review service is on one of those three platforms and neither case applies, it sets the new effort value on the retry and sends `fallback_credit_token` as usual.